The Synthflow connector is not limited to reading. It reads the data in a user's Synthflow workspace, and it can also make changes on the user's behalf. Its Claude marketplace listing states that "destructive actions like deletions are clearly marked and confirmed." Synthflow itself is a service for building and operating AI voice agents that make and take phone calls.